How many subscribers are active, how many people newly signed up, how many cancelled and why, and what revenue and paid invoices look like are business questions a Subbly merchant may put to an AI assistant. The Subbly Ecommerce Toolkit plugin in the Claude marketplace has a component that answers them using the store's live data while leaving the store unchanged. That component is named `subbly-store-insights`.